**Q:** My Agent Skill has to log in to an internal service. Where does the password go? I was planning on a small config file next to `SKILL.md`.

**A:** Keep it out of the Skill entirely. API keys, tokens, and passwords should never appear in Skill content, and a config file in the Skill directory is Skill content. Use environment variables or a secure credential store instead. Expect an enterprise reviewer to look for this, because the review checklist includes a step verifying that no credentials are hardcoded in Skill files. Hardcoded secrets are rated a High concern since they get exposed in Git history and the context window.